`close_on_presentation` concerns how a turn ends in anthropics/commerce-agents on models earlier than the 5.5 models. There the text goes ahead of the components, and a round of clean components with `present_suggestions` beside them ends the turn (`round_closes_turn` in `commerce_common/turn.py`). The Agent SDK runtimes do this through a `PostToolBatch` hook, `close_on_presentation_hook` in `commerce_common/agent_sdk.py`. According to the commerce-ui-tools skill, the 5.5 models differ: they return text written beside a tool call as a thinking block, which no host shows, so the reply's text is the turn's last round, which calls no tool.